**Check the fields you use before touching the desktop**

Every field that a desktop tool method reads is the driver's to verify, since the beta computer toolset in Claude's Python and TypeScript SDKs shouldn't be relied on to check a call's input. When a value makes the call impossible to run, tell Claude what is wrong, so that the model (`claude-opus-5-6`, for instance) can read the reason and send a fixed call. The mechanism for that is `ToolError`, which Python code raises and TypeScript code throws:

```python
from anthropic.tools import ToolError

def check_point(x: int, y: int) -> None:
    if not (0 <= x < 1280 and 0 <= y < 720):
        raise ToolError(f"[{x}, {y}] is outside the 1280x720 screenshot")
```